A tabletop miniatures shop asks Claude for a huge illustrated-catalog script covering every product line. Its code continues a cut-off response exactly once, and the largest catalogs still end early.

Under Resumable Messages, the beta Claude API feature using the `resumption-2026-10-08` header, a resuming request can pause just as the first one did. When the output is large relative to `max_tokens` or the server timeout, one turn may need several resuming requests. The shop's single retry should become a loop:

1. Read the paused response and take the resumption token from `stop_details.resumption`.
2. Add the newly completed blocks to the assistant message that holds the earlier ones.
3. Send the same request with the new token in `resumption`.
4. Repeat until the turn ends; `stop_reason` `end_turn` means it is finished.

Incomplete blocks stay out of the request, since the API replays them.